**Cloud sessions**, **Chat and Cowork unified**, and **Project coordinator** are the three organization settings that turn on Claude's Projects feature (public beta) for a Team or Enterprise organization. An Owner enables them in that order. **Cloud sessions** is under **Organization settings > Claude Code**, **Chat and Cowork unified** is under **Organization settings > Capabilities**, and **Project coordinator** is under **Organization settings > Projects**. Projects aren't available to some organizations, so check the organization and seat requirements before starting.